Curl is the way to reach two legacy reporting endpoints on Claude Platform, because they are not available in the SDKs. Before depending on them, confirm that your platform offers them by reading `https://platform.claude.com/docs/en/manage-claude/usage-cost-api.md`. The endpoints in question are `cost_report` and `usage_report`, known together as the legacy Usage & Cost Reports.